Showing what the other side knew is the reason a counterparty's breach notice earns a place in a matter's fact timeline. Such a notice is entered in `chronology.md` with a 🟡 tag, meaning relevant, since it establishes their knowledge. It can appear in a second file too: if the intake referenced the notice, it is also recorded in `history.md`, the running log that counsel keeps. This illustration is offered by the /chronology skill of the litigation-legal plugin in Anthropic's GitHub repository anthropics/claude-for-legal.